**Checking stock, calling Square and asking Mailchimp what it can do**

Stock levels for several Shopify products take several calls, since Anthropic's small-business plugin notes that no bulk read exists and `get-inventory-levels` accepts a single `productId`. Working with Square starts by naming a `service`, for example `customers`, `inventory`, `refunds` or `payments`; without one, `get_service_info` and `get_type_info` fail, and with one the next step is `make_api_request`. For Mailchimp, the owner's aim is written out as `user_request` and paired with an enum `category`, and the answer is shown word for word. That Mailchimp tool is `get_capabilities`.